Backoff belongs between the uploads that you resend to the Claude Platform Plugins API while finding out whether an earlier attempt was stored. Pair it with a limit on how long you keep trying. You choose that limit yourself. Once you reach it, send no more uploads and contact support, giving the `request_id`. This applies to resends of both Create a plugin and Create a version.